# SCIM and JIT when removing users from Claude Enterprise

SCIM and JIT (just-in-time) provisioning treat user removal differently in Claude Enterprise. With SCIM, users removed from the identity provider (IdP) app are removed from Claude automatically. With JIT, they stay in the member list until an admin removes them. Removing a user only in Claude doesn't last: that user is added again the next time they log in with SSO (single sign-on).